**How Enterprise Admin API key permissions are organized**

A scope is a named permission held by an Enterprise Admin API key, and it determines what the key may do on a particular API. The scopes are grouped by the API they serve. The Admin API accounts for four groups: user management, project tags, IP allowlist, and Claude Academy enrollments. The remaining groups belong to the Plugins API, Connectors API, Claude Tag API, Claude Code Managed Settings API, Spend Limits API, the analytics APIs, and the Compliance API.

Three conditions decide whether a scope is usable in practice.

*Who creates the key.* The primary owner may pick any scope from any group. An organization owner has a narrower choice: Compliance API scopes only, and only on a key for their own organization. Anything outside those two limits is a request to the primary owner.

*Whether the API is switched on.* The four Compliance API scopes work only while the Compliance API is on:

* `read:compliance_activities` reads the Activity Feed.
* `read:compliance_user_data` reads user content and records.
* `read:compliance_org_data` reads organization-level data.
* `delete:compliance_user_data` is the group's one delete scope.

*Whether the feature is in beta.* Four groups cover beta APIs: Admin API project tags, Admin API IP allowlist, the Connectors API, and the Claude Code Managed Settings API. Two individual abilities inside other scopes are in beta as well. One is signing members out everywhere, which is part of `write:members`. The other is reading user preferences, which is part of `read:compliance_user_data`.